**How the Computer Toolset Quickstart is put together**

The Computer Toolset Quickstart lives in the `computer-toolset` folder of Anthropic's GitHub repository anthropics/claude-quickstarts. It is the minimal VNC example of Claude's computer toolset, identified as `computer_toolset_20260801`, and it comes in Python and TypeScript. A developer declares a single toolset entry in `tools`. Each desktop action, such as `screenshot`, `left_click` or `type`, is then a tool of its own for the model to call, and a driver carries out those calls on a desktop.

The example driver is `vnc_computer.py` in Python and `vnc-computer.ts` in TypeScript. It subclasses the abstract computer toolset in the Anthropic SDK and controls one desktop over VNC, speaking raw RFB, the protocol VNC uses. It runs to a few hundred lines, exists to show the interface, and is not production code.

Work is divided between the driver and the SDK. The driver implements ten tools: `screenshot`, `left_click`, `right_click`, `double_click`, `triple_click`, `mouse_move`, `scroll`, `type`, `key` and `wait`. Seven others are left out: `zoom`, `left_click_drag`, `left_mouse_down`, `left_mouse_up`, `middle_click`, `hold_key` and `cursor_position`. From the SDK come the tool schemas, the refusal of any tool the driver does not implement, and the tool runner.

The place to start reading is `run.py` or `run.ts`. That script builds the example driver, hands it to the tool runner, and prints each message from the model as it arrives: the tool calls, then the final answer. Since `run` depends only on the SDK's abstract toolset, a different driver follows the same four steps. It is built, passed in `tools`, used in a loop over the tool runner, and closed when the loop ends.